**Q: When an alert comes through a Claude Code channel, it spins up a new cloud instance to handle it, right?**

No. A channel is an MCP server that pushes messages from non-Claude sources into the local Claude Code session that is already running on your machine. It doesn't spawn a fresh cloud session, and it doesn't wait to be polled.

Events only arrive while that session is open. For an always-on setup, run Claude in a background process or a persistent terminal.

Channels are a research preview. They need Anthropic authentication through claude.ai or a Console API key, and they aren't available on Amazon Bedrock, Google Cloud's Agent Platform, or Microsoft Foundry. Team and Enterprise organizations must enable them explicitly.